# How to roll out Claude Desktop on 3P

Claude Desktop on third-party (3P) is the Claude Desktop app paired with a configuration that points to your own inference provider. It is intended for organizations that have security, regulatory, or contractual requirements ruling out claude.ai and the Claude API as first-party routes for their data. If no such requirement applies, standard Claude Desktop on a Team or Enterprise plan takes less work to deploy and gets new features sooner.

To try 3P mode before a rollout, set up a single machine. The full deployment has five steps.

1. **Check the devices.** Review the system requirements, then check device readiness.
2. **Prepare the inference provider.** Each one has its own guide: an LLM gateway, Amazon Bedrock, Amazon Bedrock Mantle, Claude Platform on AWS, Google Cloud's Agent Platform, Claude Models on Google Cloud (Anthropic managed), Microsoft Foundry, or the Claude API.
3. **Allow network access.** Let the required hosts through your firewall. Deployments that will use the Enterprise Admin Console also need the console's sign-in and configuration hosts allowed.
4. **Deliver the configuration.** Pick the Enterprise Admin Console, a bootstrap server, or the mobile device management (MDM) system you already run, such as Jamf, Intune, Workspace ONE, or Group Policy. With the Claude API as provider, use MDM or a bootstrap server.
5. **Install and verify.** Put Claude Desktop on users' devices, then verify the deployment.

Because step 3 depends on whether you use the console, decide on the delivery model before changing firewall rules.

Two documents on Anthropic's Trust Center support planning. The Claude Desktop Security Overview (Third-party platforms) describes architecture, telemetry, and controls for 3P mode. The Claude Cowork Desktop Security Architecture Overview treats the threat model, sandbox boundaries, and data flows, and you must request access to it.